Code that uses the `YUVRawDataI420` class from the Zoom Video SDK for Windows needs the raw data definition header, because some other headers carry only a forward declaration of the class. Adding `#include "zoom_sdk_raw_data_def.h"` supplies what is missing. In the Build Errors Guide of the Zoom plugin, from Anthropic's knowledge-work-plugins repository, that include is the listed fix for this compiler message:

```
error C2065: 'YUVRawDataI420': undeclared identifier
```